# Reference: `CallError` in the Anthropic Rust SDK

In the Anthropic Rust SDK (beta), a call to the Claude API that fails returns a `CallError`. Two of its variants are covered here.

**`CallError::Api`** represents an error from the API. Its `kind()` method tells errors apart, and comparing the result with `ApiErrorKind::RateLimit` picks out rate limiting.

**`CallError::Decode`** is returned when a response doesn't match the type that it should have. Calling `unvalidated::<Message>()` on the error gives an `Option`, and when it holds a value, you read the response one field at a time through methods such as `id()`.

```rust
match client.messages().create(params).await {
    Ok(message) => println!("{}", message.id),
    Err(CallError::Api(error)) if error.kind() == ApiErrorKind::RateLimit => {
        eprintln!("Rate limited: {error}");
    }
    Err(CallError::Decode(error)) => {
        eprintln!("{error}");
        if let Some(message) = error.unvalidated::<Message>() {
            println!("{}", message.id()?);
        }
    }
    Err(error) => return Err(error.into()),
}
```

Note the difference in access: a validated message exposes `message.id` as a field, while the unvalidated view uses `message.id()?`, which can fail.

**How retries relate to these errors.** Some failures are retried automatically. The default allows up to two retries, or three attempts in total, for connection errors, timeouts, 408 Request Timeout, 409 Conflict, 429 Too Many Requests and 5xx server errors. A response can override the status-based choice with an `x-should-retry` header set to `true` or `false`, which the SDK obeys. The pause between attempts lasts as long as the `retry-after` header specifies, or else follows a short exponential backoff.